**Get Skill on Microsoft Foundry**

On Microsoft Foundry, the beta Get Skill endpoint retrieves one skill from the Foundry resource's own host, under the `/anthropic` path:

```bash
curl https://$ANTHROPIC_FOUNDRY_RESOURCE.services.ai.azure.com/anthropic/v1/skills/$SKILL_ID \
    -H 'anthropic-version: 2026-10-21' \
    -H "api-key: $ANTHROPIC_FOUNDRY_API_KEY"
```

`$ANTHROPIC_FOUNDRY_RESOURCE` fills in the first part of the host name, and `$SKILL_ID` identifies the skill. The Foundry API key is sent in a header named `api-key`.